**Why a warm prompt cache goes cold, and how a schedule prevents it (Claude Messages API, Python)**

A prompt cache entry holds an already processed prefix of a prompt for a limited time, its TTL. Pre-warming fills such an entry before anyone needs it, so the first user avoids the extra time-to-first-token of a cache miss. The order of events matters: the application sends the pre-warm request at startup or on a timer, waits until it completes, and only then forwards user requests.

```python
import anthropic

client = anthropic.Anthropic()

SYSTEM_PROMPT = [
    {
        "type": "text",
        "text": "You are an expert software engineer with deep knowledge of distributed systems...",
        "cache_control": {"type": "ephemeral"},
    }
]

def prewarm_cache() -> None:
    client.messages.create(
        model="claude-opus-5-6",
        max_tokens=0,
        system=SYSTEM_PROMPT,
        messages=[{"role": "user", "content": "warmup"}],
    )

def respond(user_message: str) -> anthropic.types.Message:
    return client.messages.create(
        model="claude-opus-5-6",
        max_tokens=1024,
        system=SYSTEM_PROMPT,
        messages=[{"role": "user", "content": user_message}],
    )
```

Both functions share one `SYSTEM_PROMPT` object and one model. They differ only in the token budget and the user message. The budget of zero is deliberate. Some applications warm the cache with `max_tokens: 1`, but zero is the better value wherever the request permits it, since it bills no output tokens, leaves no one-token answer to throw away, and states plainly what the call is for.

Pre-warmed entries get no special lifetime. Consider an internal coding assistant that starts at 09:00 and receives its first question at 09:20. With the default 5-minute cache, the entry written at startup has expired by then. One remedy is to call `prewarm_cache()` again at least every 5 minutes. When the gaps between user requests are longer than that, the 1-hour cache duration is the intended choice. A pre-warm that finds the prefix uncached pays a cache write charge like any other request.